Dart and Flutter is the official Claude plugin for Dart and Flutter, and it is listed in the Claude plugin marketplace. Adding it to Claude installs two things: a set of Flutter/Dart Skills and the Dart MCP server. The marketplace listing describes them as being for building natively compiled applications for mobile, web, desktop and embedded devices from a single codebase.